**Reading before writing: the `/items` route example**

Reading before writing means that a Claude agent looks at a file's existing contents before editing it. In one example, Claude is asked to add an `/items` route to a Python file. It begins by reading `main.py`, 31 lines in this case, to understand the current structure. Only then does it update the file, with 5 additions that define a `get_items` function. Working in this order lets Claude make the change safely without breaking existing functionality.